During a quarterly cost review, Elena, a procurement lead at a biotech company, notices that one scientist's cap is higher than she remembers. She wants to trace which request led to the change.

The trail is in the `anthropic_effective_spend_limits` data source of the Anthropic Terraform provider, which is in public beta. When a row has an `auto_raise`, meaning an automatic raise on the member's own per-user limit, the nested `spend_limit_increase_request_id` holds the tagged ID of the spend-limit increase request whose automatic approval set the limit. These IDs have the form `slir_...`.

```hcl
data "anthropic_effective_spend_limits" "all" {}

output "raise_requests" {
  value = [for row in data.anthropic_effective_spend_limits.all.items :
    row.auto_raise.spend_limit_increase_request_id if row.auto_raise != null
  ]
}
```